**The new model's prompting guide and the trial agent**

The prompting guide for a new model is the starting point for drafting changes to a Claude Managed Agents (beta) agent's system prompt, its skills and the messages you send. Those drafts then go onto a copy of the agent, along with the new model, the settings you chose and the advisor (a second model that the agent consults). Run your typical tasks on both the original and the copy, and compare the results, cost and latency before updating the original.